When a background test run disappears from the list in Lukas's CI viewer, he wants to show at once whether it passed or failed. He wonders whether he needs a delay in case the outcome arrives after the removal.

No delay is needed. In the TypeScript Agent SDK, `background_tasks_changed` (`SDKBackgroundTasksChangedMessage`, Claude Code v2.1.203 or later) carries the full set of live background tasks. When a task ends, its `task_updated` and `task_notification` messages arrive before the `background_tasks_changed` message that drops it from that set. By the time Lukas sees the task gone, the messages about its ending have already been delivered.

The guarantee covers only the end of a task. Any other ordering between `background_tasks_changed` and the per-task events is unspecified, so Lukas can't assume that `task_started` comes before the task first shows up in the `tasks` array. His viewer has to accept a `task_id` that it hasn't seen yet.